**Threat model and data-flow docs for Claude Desktop**

*I'm evaluating Claude Desktop on 3P and want the real technical material: how the app is secured, which threats were considered, how data moves. Does Anthropic publish that anywhere?*

It does, on the Anthropic Trust Center at https://trust.anthropic.com. There you'll find security architecture, threat-model and data-flow documentation. The material covers both Claude Desktop and Claude Desktop on 3P, the third-party mode that routes model inference through a provider you configure, such as Amazon Bedrock, Google Cloud's Agent Platform or Microsoft Foundry. Anthropic's certifications and compliance reports are on the Trust Center as well.